"Did my profile get linked?" is a question the end customer can answer more directly than the platform can. None of the fields on a Claude Platform user profile says that it has been connected to an end customer's Anthropic organization, so the platform has no such value to read. The customer can check by logging in to Anthropic's Verification Portal, where a user profile that was linked appears in the section named **Linked accounts**.